When an artifact that Claude built, such as a small interactive tool or a single-page website, shows an error, you can pass the error text to Claude without retyping it. A button near the error message places the details in a new message, and you send that message yourself so Claude can work out the cause and propose a fix. The button is labeled "Try fixing with Claude." The attempt may not succeed, since certain errors take further troubleshooting.